`/compact` is a Claude Code command that asks the model to summarize the conversation so far and then replaces the history with that summary. The result is lossy. On the other hand, the user writes nothing, and Anthropic's April 15, 2026 session management guide notes that Claude might be more thorough in including important learnings or files. Instructions passed with the command steer the summary:

```
/compact focus on the auth refactor, drop the test debugging
```

The guide suggests it when a task is still underway but the session is bloated with stale debugging or exploration.